**Q: What fields do I send to mount an S3 folder into a Managed Agents session on Bedrock? Can I skip the access mode and get a default?**

You can't skip it. In the beta Claude Managed Agents Create Session request on Amazon Bedrock (`POST /anthropic/v1/sessions`), an `s3_mount` entry in `resources` requires `mount_as`, so no folder starts writable unless you ask for it. The value is `"read_write"` or `"read_only"`.

The other required fields are `type: "s3_mount"`, `mount_path` (where the folder appears in the sandbox), `region` (the bucket's AWS Region, such as `us-east-1`) and `s3_uri`. The fields `description`, `instructions` and `is_output` are optional.

```json
"resources": [{
  "type": "s3_mount",
  "mount_as": "read_only",
  "mount_path": "/mnt/reference",
  "region": "us-east-1",
  "s3_uri": "s3://example-bucket/reference/"
}]
```